**Q: We send long PDFs to Claude through the API and the input bill hurts. Is there a cheaper way than including every page?**

Upload the file and let Claude extract just the pages or passages it needs, rather than rasterizing every page (turning each into an image) into context. PDFs, like images, are tokenized on the Claude API by pixel area, at roughly one token per 28×28 patch, so you pay for resolution rather than for information. The treatment is the same one that works for a large CSV, where the file is uploaded through the Files API and Claude queries it with the code execution tool: the document stays outside the context window and only the extracted parts enter it.